**How to Check Whether the Spanner Plugin Suits Your Setup**

These steps walk through the Claude Marketplace listing for the Spanner plugin, found at claude.com/marketplace/plugins/spanner, one field at a time.

1. **Match the purpose to your data.** The plugin exists so that users can connect to Spanner data and interact with it in natural language, meaning ordinary written requests. If the data you want to work with is Spanner data, the plugin addresses that case. The marketplace files it in the Databases category.

2. **See what comes in the package.** Look under "What's included." You will find a single component, a connector called Spanner. Nothing else is listed there.

3. **Note where that component runs.** The Spanner connector is marked "Runs on your computer," so it executes on the user's machine. Plan for your own computer to be the place where the connector operates.

4. **Read the developer tier.** Spanner's listing shows the tier Verified. In the Claude Marketplace, a Verified plugin is one that comes from a developer whose identity Anthropic has verified. Take the label as a statement about the developer's identity, because that is what the marketplace's definition covers. A "Learn more" link sits beside the definition.

5. **Add the plugin.** When the purpose, the locally running connector and the Verified tier fit what you need, use the listing's "Add to Claude" link, which opens in a new tab.